**Finding what a directory resync targeted**

An organization directory resync targets sync destinations, with accounts and rbac as examples. In Anthropic's Compliance API, that information is attached to the activity logged when the resync is started asynchronously. Request `GET /v1/compliance/activities`, locate the `org_directory_resync_started` activity, and read its `sync_destinations` field, an array of strings. Since the field is optional, a given record may not include it.